Healthcare claims that are aging, accounts receivable (A/R) still outstanding, and payer follow-up done by hand are the three problems that one Claude marketplace listing says its plugin addresses. In the listing's words: "Use it to follow up on aging claims, investigate outstanding A/R, and reduce manual payer follow-up." That sentence describes Substrate Claim Status, a plugin for checking claim status within Claude, available to those with a Substrate account.